**Handling unsupported schema constraints in Rust requests to Claude**

A JSON schema loaded from a file or an OpenAPI spec may contain constraints, such as `minimum`, that Claude structured outputs do not support, and unsupported schema features return a 400 error. Those constraints can be carried over as text in the field descriptions. A developer using the Claude Rust SDK gets this rewrite by running the raw schema through `anthropic::json_schema::transform()` ahead of sending it.